**We wrap `git` with an allowlist script on our Claude Code self-hosted runner. What do we have to permit when moving to 2.1.341?**

Claude Code 2.1.341 (December 9, 2026) changed the git commands that start a self-hosted runner session, and a `git` wrapper must allow the new ones. Examples include `symbolic-ref`, `for-each-ref`, `version`, and fetches into `refs/worktree/`. Treat those as examples rather than a complete list.

Expect more updates beyond that version: a later release made a breaking change to what Claude Code passes to git, and warned that sessions and plugin installs can fail if your own `git` script blocks what it doesn't know.